**"Getting started - how to pass images into Claude"**

"Getting started - how to pass images into Claude" is a Claude Cookbook tutorial by Alex Albert, published on March 3, 2024. It teaches how to send images to the Claude API using the Anthropic Python SDK, the `anthropic` package. Two cases are worked through. The first reads a JPEG file from local disk, and the second handles an image for which only a URL is known. Both examples call the model `claude-opus-5-5`.